# A letter to a new administrator of a Claude Enterprise organization

Dear Noor,

You inherit our automation this week, so here is what the last third of October 2026 changed for Claude Enterprise (claude.ai) organizations like ours.

Start with the simplest item. Inference hooks left beta for Claude Enterprise organizations on October 20, so remove the "beta" label from our inventory.

Slack is where you will save the most time. People often ask why Claude Tag is configured one way in a particular channel. The Claude Tag API, in beta from October 23, shows which settings apply in a channel and where each one comes from. It can also read and change settings on channels and workspaces and attach Access bundles. Its endpoints sit under `/v1/organizations/claude_tag/` and need the `experimental-claude-tag-2026-10-21` beta header. The credential is an Admin API key that our primary owner creates in claude.ai, with the `read:claude_tag` or `write:claude_tag` scope. Our sister team has a Claude Console organization, and this API was not available to them.

The monthly spending report calls `cost_report` and `user_cost_report` in the Claude Enterprise Analytics API. On October 29 those two became legacy, along with `usage_report`, `user_usage_report` and the separate Usage and Cost API. All of them remained supported, so the report is not broken, and Anthropic published migration guides.

The newer option is the Usage and Cost Analytics API, launched in beta that same day with the `analytics-usage-cost-2026-08-24` header. Token usage comes from `/v1/organizations/analytics/usage` and cost from `/v1/organizations/analytics/cost`. Results can be filtered and grouped by dimensions such as model, workspace, API key, and the user or service account behind a request. It covers Claude Console organizations too, so the sister team can use the same endpoints.

Regards,
Tomas